**Am I right that the Dx Winforms plugin for Claude can help with arranging a form, including tabbed groups and table-style layouts?**

You are. Form arrangement is the subject of the devexpress-winforms-layout skill, which DevExpress includes in its Dx Winforms plugin in the Claude marketplace. The skill covers DevExpress WinForms Layout Management, that is, the form layout and docking controls. One of those controls is LayoutControl, and for it the skill addresses three layout modes: free, flow and table. It also covers LayoutControl's groups, tabbed groups, size constraints and runtime customization, so both of the things that you asked about fall within it.